The Slack interactive connector, labeled "from Salesforce" in Anthropic's January 26, 2026 announcement, brings Slack into a Claude conversation through MCP Apps. Users can search and retrieve Slack conversations for context and generate message drafts. A formatted preview lets them edit and format a draft their way, and they can review the message before posting it.